An unused-permission scanner at a crossword-puzzle publisher flags several grants on roles named `anthropic-efs-…` and suggests removing them. The roles serve the publisher's own Amazon S3 bucket for Claude's Enterprise Frontier Safeguards (EFS).

Some idle grants are deliberate. The EFS CloudFormation template includes statements that Anthropic did not use when the file was written, so that a later use needs no update to the stack. The maintenance role has `ListUnfinishedMultipartUploads`, which allows `s3:ListBucketMultipartUploads` on the bucket. The verify role has `ReadInventoryManifests` and `ListInventoryReports`, along with `ReadBucketTags`, `ReadIntelligentTieringConfiguration` and `DescribeBucketKey`.

The publisher should mark these six statement IDs as expected in the scanner and leave them in place. The roles and their policies are not to be edited after deployment.